An engineering director asks her cloud administrator how much each individual developer spends on Amazon Bedrock through Claude apps gateway. He checks and finds that AWS shows only the gateway's own role, because the gateway signs every request with it.

The gateway's `assume_role` setting makes AWS see each developer separately. Setup takes three steps:

1. Create a second IAM role that holds the Bedrock permissions and trusts the gateway's principal, meaning the ECS task role or the EKS IRSA role.
2. Grant the gateway's principal `sts:AssumeRole` on that new role.
3. On the Bedrock upstream, set `assume_role` with `session_name: email`.

After that, the gateway signs each developer's requests with credentials from a role session named after their email. The gateway must be running Claude Code v2.1.281 or later. The second role may live in the same AWS account or in another one.